While reviewing infrastructure for a meal-kit ordering assistant, Adaeze finds a block of public signing keys pasted into the Terraform file that connects GitHub Actions to the Claude API. She asks who updates them, and nobody knows.

Those are inline keys in the `jwks` attribute of a Workload Identity Federation issuer, the resource that represents the service minting the workload's identity tokens. Inline keys rotate only when someone changes the configuration, which is why they are best avoided. The better setup lets the issuer find its signing keys through OIDC discovery.

With Anthropic's Terraform provider, the GitHub issuer needs no pasted keys:

```hcl
resource "anthropic_federation_issuer" "github" {
  name       = "github-actions"
  issuer_url = "https://token.actions.githubusercontent.com"
}
```

An issuer that backs a rule with the `org:admin` scope is a special case, because later changes to it are made in the Claude Console.